AI Fluency for Scientists (beta), a Claude Academy course, is organized into six sections, in this order:

1. Lay the groundwork
2. Give AI the context and goals it needs
3. Build good habits for working with AI
4. Learn to work agentically
5. Find the edge of Claude's evolving capabilities
6. Set benchmarks for the progress that matters to you